**I'm designing a Claude Agent SDK agent that has plenty of detailed data files. What belongs in CLAUDE.md, and what should stay in those files?**

The Claude Cookbook tutorial "The chief of staff agent" (September 12, 2025) recommends four kinds of content for CLAUDE.md, the file the agent loads as persistent context:

- High-level context and strategy
- Company information and standards
- Pointers to where detailed data lives
- Guidelines on when to use high-level versus detailed numbers

It suggests thinking of CLAUDE.md as an "onboarding document" that orients the agent. The detailed files play the role of "source systems" that the agent can query when precision matters. In the tutorial's scenario, the rounded burn and runway figures sit in CLAUDE.md, while month-by-month data sits in `financial_data/burn_rate.csv`.